# How to collect logs, traces, and metrics from self-hosted Claude Managed Agents

In self-hosted Claude Managed Agents, you run the server, its database, and the sandboxes where agent tools execute. The server emits operational data, and your own systems store it.

**1. Collect the log.** The server writes its log to standard error. Under Docker, Kubernetes, or a service manager, that system picks the log up from standard error.

**2. Optionally send the log to OpenTelemetry too.** Set this environment variable for the server:

```bash
OTEL_LOGS_EXPORTER=otlp
```

The server then sends its log lines to your OpenTelemetry collector in addition to standard error. Those lines can identify people.

**3. Turn on traces and metrics.** Neither is recorded until you enable it with the standard OpenTelemetry environment variables, and the data goes only to the destinations that those variables name. Metrics can also be exposed on a Prometheus endpoint, which is off by default.

**4. Set retention downstream.** The server keeps no log files and stores no traces or metrics. How long they last is decided by your log pipeline, your collector, and your tracing backend.

**5. Account for the model reply records.** Separately from telemetry, the server keeps a record of each model reply, for 45 days by default. The record survives deletion of its session. An administrator can use it to find the session and the people behind a reply. It contains no conversation content. It contains IDs and, when single sign-on is in use, people's identifiers, which can be email addresses.